An outage, an error response or a missed timeout at a Claude Enterprise organization's AI security server leaves Inference hooks without an allow or deny verdict for a request. If failures attributable to the server are sustained, a circuit breaker trips and Anthropic stops contacting the server; an automatic reset is possible when verdicts come back. In both cases, the single failed request and every request while the breaker is tripped, the request is either blocked or allowed through uninspected. The organization makes that choice in its failure handling setting.